Each request in a hand-written Go tool loop for Claude sends the conversation history and the tool list again. You begin with a slice holding the user's question, create a client, and repeat the request inside `for` as the slice grows. With the Anthropic Go SDK, those values travel in `anthropic.MessageNewParams`, here with model `claude-opus-5-6` and `MaxTokens` of 16000, and the method that sends them is `client.Messages.New`.

```go
messages := []anthropic.MessageParam{
    anthropic.NewUserMessage(anthropic.NewTextBlock("What is 2 + 3?")),
}
client := anthropic.NewClient()
for {
    // tools is a []anthropic.ToolUnionParam defined earlier
    params := anthropic.MessageNewParams{Model: "claude-opus-5-6", MaxTokens: 16000, Messages: messages, Tools: tools}
    resp, err := client.Messages.New(context.Background(), params)
    if err != nil {
        log.Fatal(err)
    }
    messages = append(messages, resp.ToParam())
    // stop-reason checks and tool execution go here
}
```